A startup founder has a free hour on a Friday. She wants to hear from people who have already shipped a product on an AI model, and she would like someone from the model's maker in the conversation too.

Anthropic offers an on-demand webinar that fits. Its full title is "Building Products on Claude Opus 4.7 — A Customer Success Story with Solve Intelligence and Blitzy." Founders and product leaders from the two companies appear alongside a member of Anthropic's Applied AI team. The featured speakers are Sanj Ahilan, co-founder and Chief Research Officer at Solve Intelligence; Sid Pardeshi, co-founder and CTO at Blitzy; and Marius Buleandra of Anthropic's Applied AI team, who is a former YC founder.

Because the session is on demand, she can watch it in her free hour. Its page is https://claude.com/resources/webinars/building-products-on-claude-opus-4-7.